A developer whose Zoom Contact Center integration breaks in one of five ways can find likely causes and checks for each in one document. The five cases are a failing rejoin flow, behavior that shifts after a release, an unresponsive native service, engagement context that is missing, and Campaign SDK methods that throw. That document is "Common Drift and Breaks", part of the Contact Center skill in the partner-built Zoom plugin for Claude, found in the anthropics/knowledge-work-plugins repository on GitHub.